The colors in Farah's event-RSVP widget match Claude, but the lettering doesn't: her text never appears in the host's typeface, even though her script injects the font rules. A teammate suggests allowing several public font sites at once to see what works.

One origin is what the MCP App needs. For `applyHostFonts`, the `@modelcontextprotocol/ext-apps` helper that injects the host's `@font-face` rules, to load Anthropic Sans, the UI resource's content security policy allowlist must include `https://assets.claude.ai`:

```ts
_meta: {
  ui: {
    csp: { resourceDomains: ["https://assets.claude.ai"] },
  },
},
```

The teammate's shortcut carries a risk. `resourceDomains` also adds each listed origin to `script-src` and `style-src`, so it should hold only origins trusted to serve executable code. For third-party fonts, bundling them into the widget is preferred over allowlisting public CDNs.